**Q: First time publishing anything here. What will the Sign in with Claude review dialog ask me for?**

After you click **Submit for review** on your OAuth app's page in the Claude Console, a dialog box opens. It may show up to three things:

- **Prove your domain:** Add the TXT record that it gives you where you manage your domain's DNS, click **Check**, and click **Continue** when the domain reads **Proven**.
- **Include your connectors:** This lets you submit connectors with the app's review. Read up on connector submission before selecting any.
- **A terms checkbox:** Select it if it appears.

Finish by clicking **Submit for review** again, which sends the app. Sign in with Claude is in beta, so this flow can change.